# The Meeting Dashboard Integration in the Zoom Plugin

The Zoom plugin, kept at partner-built/zoom-plugin in the anthropics/knowledge-work-plugins repository on GitHub, is a Claude plugin for planning, building and debugging Zoom integrations. Its use case "Meeting Details with Event Subscription" includes a "Complete Integration Example": a Meeting Dashboard Integration written for Node.js with Express, axios and crypto. Two skills are chained in it. The zoom-rest-api skill supplies a meeting's details, and the webhooks skill supplies real-time event updates.

## What the server exposes

The server listens on port 3000 and offers three endpoints:

| Endpoint | Purpose | Skill |
|---|---|---|
| `GET /api/meetings/:id` | Fetch and track a meeting | zoom-rest-api |
| `GET /api/meetings/:id/status` | Get meeting status | none named |
| `POST /webhooks/zoom` | Webhook receiver | webhooks |

## Where the state lives

All three endpoints share one store, an in-memory JavaScript Map. The comment above its declaration warns that production code should use Redis or a database instead:

```javascript
// In-memory store (use Redis/database in production)
const meetings = new Map();
```

## What the status endpoint reports

The status endpoint reads from that Map. For a meeting with no record, it answers with HTTP 404 and the error "Meeting not tracked". For a tracked meeting, it returns seven fields: `id`, `topic`, `status`, `participants_in_meeting`, `total_participants`, `events_count` and `last_event`. When the record carries no status, `status` defaults to `'scheduled'`. The `participants_in_meeting` value counts only participants whose status is `'in_meeting'`, while `total_participants` is the length of the whole participants list.